**I have a `boolean allow` and the paused call's ID in hand. How do those two values get back to the Claude Managed Agents session from Java?**

Put them in a tool confirmation, the event that answers a paused tool call, and send it like any other session event with the Anthropic Java SDK:

```java
client.beta().sessions().events().send(session.id(), EventSendParams.builder()
    .addEvent(BetaManagedAgentsUserToolConfirmationEventParams.builder()
        .toolUseId(toolUseId)
        .result(allow
            ? BetaManagedAgentsUserToolConfirmationEventParams.Result.ALLOW
            : BetaManagedAgentsUserToolConfirmationEventParams.Result.DENY)
        .build())
    .build());
```

`toolUseId` is the `id()` of the tool-use event that paused. Your boolean is mapped to one of the nested `Result` values, `ALLOW` or `DENY`. The built confirmation goes into `EventSendParams.builder().addEvent(...)`, and the session ID is the first argument to `send`.